`tool_use` appears twice in a Python manual streaming tool loop on the Claude API: as a content block type and as a stop reason. The block type selects the calls from `response.content`, and the stop reason authorizes running them. After the loop has dealt with the stop reasons it handles explicitly, any remaining value other than `"tool_use"` counts as an early stop and raises an error.

```python
tool_uses = [b for b in response.content if b.type == "tool_use"]
# ...explicitly handled stop reasons...
if response.stop_reason != "tool_use":
    raise RuntimeError(f"stopped early: {response.stop_reason}")
```